Empty files that you never created, like `.gitconfig` and `.bashrc`, may be listed when Claude Code's pull request command `/ship` leaves a commit to you. Leave them alone for now: no stashing, committing, or deleting, because a running command still depends on them. They disappear when that command finishes or when you stop it, which `/tasks` lets you do. If no sandboxed command is still running and they remain, delete the leftover files by hand. On Linux and WSL2, what puts them in the checkout is the Claude Code sandbox.